A bot already inside a Zoom meeting stays connected even after the credential that authenticated it as a Zoom user has expired. The reason, given in the bot authentication reference of the Zoom plugin in Anthropic's knowledge-work-plugins repository, is that expiry is checked at the moment of joining. This behavior applies to the ZAK token, also called the Zoom Access Key.